# Code review: a `spawn-runner` hook under the Agent Proxy egress rule

**Context.** The team runs on-demand Claude Code self-hosted runners on Kubernetes, which a `spawn-runner` hook starts. The runners use the self-hosted Agent Proxy (public beta), and the egress rule is applied as the NetworkPolicy `claude-runner-egress`. The hook runs in a pod that has no kubeconfig file. The submitted line:

```bash
kubectl --request-timeout=30s -n claude-runners apply -f runner-pod.yaml
```

**Comment 1: nothing confirms that the rule exists.** Once the egress rule is applied, the hook should start a runner only while the rule is in place. Put this check first, so that a missing policy ends the hook with a retryable status:

```bash
timeout 10 kubectl -n claude-runners get networkpolicy claude-runner-egress >/dev/null || { echo 'egress policy check failed or timed out' >&2; exit 1; }
```

**Comment 2: permissions.** That check reads a policy, so grant the orchestrator's account `get` on `networkpolicies` in the runners' namespace.

**Comment 3: remove `--request-timeout`.** Without a kubeconfig file, the flag causes `kubectl` to ignore the pod's service account and connect to `localhost:8080`. Bound the command with `timeout` instead, and convert its exit status 124 to exit 1 so that the session retries. The 30 seconds here is the team's own choice:

```bash
timeout 30 kubectl -n claude-runners apply -f runner-pod.yaml
status=$?
if [ "$status" -eq 124 ]; then exit 1; fi
```

Treat the hook's other `kubectl` calls the same way.

**Comment 4: testing.** The new first line shows that the policy object exists. To see that the rule works, run the egress check script and confirm that each line prints `PASS`. Repeat the run whenever the rule is applied, reopened or closed.